**Two config files in the `compose` directory: which one takes my server settings?**

*I see `compose.config.yaml` and `compose.config.oidc.yaml`. My self-hosted Claude Managed Agents stack was started with `docker-compose.oidc.yml` so I could use the console. Which do I change, and how do I make the change take effect?*

Edit `compose.config.oidc.yaml`. Once the Docker Compose stack runs with the mock sign-in provider, that file is the one for the server's settings, and `compose.config.yaml` is not. After saving, restart the server container:

```bash
docker compose restart cma-server
```

In a new terminal, first run `export COMPOSE_FILE=docker-compose.yml:docker-compose.oidc.yml` again, because that line holds only where you ran it. The mock provider is for throwaway data only, as anyone who reaches it gets an administrator's token.